# Asking a person before Claude clicks or types (TypeScript)

Suppose Claude fills in a contact form through the beta browser toolset in the TypeScript SDK, and a colleague wants to approve the message before it is sent. Sending has no member (toolset action) of its own. Like purchases and accepted terms, it happens through ordinary members such as `type` and `left_click`, so the approval hook has to ask about those by name.

The hook is the `confirm` callable. The SDK calls it before each call that is about to run. Returning `true` runs the call and `false` refuses it. With no callable, nobody is asked anything.

```typescript
import type { BetaConfirmContext } from "@anthropic-ai/sdk/helpers/beta/toolsets";

const ASK = new Set(["javascript_exec", "file_upload", "left_click", "type"]);

const shown = (value: unknown): string =>
  JSON.stringify(value, null, 2).replace(
    /[^\n\x20-\x7e]/g,
    (match) => `\\u${match.charCodeAt(0).toString(16).padStart(4, "0")}`
  );

const confirm = async (ctx: BetaConfirmContext): Promise<boolean> => {
  if (!ASK.has(ctx.member)) {
    return true;
  }
  const where = ctx.tabURL ? shown(ctx.tabURL) : "a tab with no URL";
  return askUser(`Allow ${ctx.member} on ${where}?\n${shown(ctx.input)}`);
};
```

`askUser()` is your own function for prompting the colleague. This version stores no approvals, so every click and every typing call produces a question.

The question has three parts: the member, the page's URL and the call's input. The URL and the input both go through `shown()`, because each can carry text that came from the page. The function serializes the value as indented JSON, keeps newlines, and rewrites every other character outside printable ASCII as a `\u` escape with four hex digits. In a Python driver, `json.dumps(value, ensure_ascii=True, indent=2)` fills the same role.